**Q: So in the commercial-legal plugin, the positions we take as a seller stay separate from the ones we take as a buyer?**

Yes. The cold-start-interview skill of the Commercial Counsel plugin (anthropics/claude-for-legal) asks which side to calibrate your playbook for: sales-side (you are the vendor, usually on your own paper), purchasing-side (you are the customer, usually on the vendor's paper), or both. It asks because the side changes risk appetite, standard and fallback terms, approval thresholds, liability caps and indemnity direction. According to the skill, the review skills check a contract against the matching side's playbook only, and they never apply a sales-side position to a purchasing-side contract or the reverse.